Minutes after caching its hive manual for five minutes, a beekeeping advisor is updated to request hour-long storage with `"ttl": "1h"`. The developer expects a cheap read and a longer-lived entry, and two Claude API prompt caching rules say otherwise.

The first concerns position `A`, the token count at the last cache hit, which is billed as cache read tokens. A hit on an entry cached with a 5-minute TTL (lifetime) doesn't count if a 1-hour `cache_control` block after it is a miss. If a new 1-hour seasonal guide follows the manual and misses, and there is no other hit, `A` is 0 and the tokens up to the last 1-hour block are charged as 1-hour writes.

The second concerns lifetime. A request that reads an entry cached with a 5-minute TTL restarts that 5-minute lifetime, even when the request now sets `"ttl": "1h"`.